**Choosing a key scope to read an organization's Plugins**

To read the Plugins of a Claude Enterprise organization through the Claude API, a key needs one of three scopes. On an Admin API key, `read:plugins` works and so does `read:org_audit`. On a Compliance Access Key, `read:compliance_org_data` works, but only during periods when the Compliance API is enabled; otherwise that scope is not accepted. These are the credential rules for List Plugins, `GET /v1/organizations/plugins`, which is closed to Claude Platform (Claude Console) organizations and organizations with HIPAA readiness enabled.